# How to review and resolve a connector request with the Anthropic Go SDK

The beta resource `client.Beta.Organization.ConnectorRequests` in the Anthropic Go SDK lets a Go program read an organization's connector requests, see who made them, and approve or deny them.

**1. Find the requests.** Call `ConnectorRequests.List` with `anthropic.BetaOrganizationConnectorRequestListParams`. It sends GET /v1/organizations/connector_requests and gives back `*pagination.PageCursor[anthropic.BetaConnectorRequest]`.

**2. Open one request.** `ConnectorRequests.Get` takes a `directoryConnectorID` and `anthropic.BetaOrganizationConnectorRequestGetParams`, sends GET /v1/organizations/connector_requests/{directory_connector_id}, and returns `*anthropic.BetaConnectorRequest`. Note the identifier: requests are addressed by `directoryConnectorID`, as connector request blocks are, while `Connectors.Get` and `Connectors.RBACRoles.List` take `connectorID` (path parameter `connector_id`).

**3. See who asked.** `ConnectorRequests.Requesters.List` sends GET /v1/organizations/connector_requests/{directory_connector_id}/requesters and returns `*pagination.PageCursor[anthropic.BetaConnectorRequestRequester]`.

```go
// requesterParams: anthropic.BetaOrganizationConnectorRequestRequesterListParams
requesters, err := client.Beta.Organization.ConnectorRequests.Requesters.List(
	ctx, directoryConnectorID, requesterParams)
```

**4. Decide.** Approval and denial are separate methods with separate parameter types. `Approve` posts to /v1/organizations/connector_requests/{directory_connector_id}/approve, and `Deny` posts to /v1/organizations/connector_requests/{directory_connector_id}/deny.

```go
// approveBody: anthropic.BetaOrganizationConnectorRequestApproveParams
// denyParams:  anthropic.BetaOrganizationConnectorRequestDenyParams
var request *anthropic.BetaConnectorRequest
if approved {
	request, err = client.Beta.Organization.ConnectorRequests.Approve(ctx, directoryConnectorID, approveBody)
} else {
	request, err = client.Beta.Organization.ConnectorRequests.Deny(ctx, directoryConnectorID, denyParams)
}
if err != nil {
	return err
}
```

One variable can hold either result because both methods return `*anthropic.BetaConnectorRequest`, the same type that `Get` returns in step 2.